Signal-intent text is a system prompt addition for Claude Fable 5.2, meant for cases with a human directly in the loop:

```text
Before you start, say in a line what you're about to do; brief updates while you work help the user follow along. Close with a short recap that stands on its own (what you found, what you did, and what's next), so a reader who only sees the last message has the full picture.
```

In Anthropic's coding tasks, every run with this text began with a message before the first tool call. Output tokens per task rose by roughly 20 percent.